The head of technology at a credit union is shortlisting AI models for reading long lending and policy documents, and she wants to hear why a bank that compared several settled on the one it did.

Anthropic's MVB Bank case study gives two reasons for MVB Bank's choice of Claude. The first was fit with its controls: Anthropic's approach to safety matched the oversight a regulated bank works under. The second came from testing several AI models. Joel Hawks, MVB's SVP of AI, Automation, and Data, said, "Claude handles natural language remarkably well, far better than the other models we tested." He added that banks work with complex documents every day, from loan files to regulations and policies, and that Claude breaks them down into relevant summaries teams can act on. This is Hawks's assessment from MVB's own tests, and the case study does not name the model versions compared.